Yusuf runs an older Model Context Protocol (MCP) server that still uses the HTTP+SSE transport. He hears that new retirement rules were adopted and fears they broke his server or cut short a promised support period.

SEP-2596, the feature lifecycle policy created 2026-04-17, introduces a process and does not change protocol behavior. It assigns a Deprecated state and an earliest removal to two features that were already informally deprecated. Neither had a stated removal date, so no commitment was shortened.

- HTTP+SSE transport: migrate to Streamable HTTP. Earliest removal is three months after SEP-2596 reached Final.
- The `includeContext` values `"thisServer"` and `"allServers"` in `sampling/createMessage`: omit the field or use `"none"`. They follow Sampling's schedule (SEP-2577).

Yusuf should move to Streamable HTTP. Removal remains a Core Maintainer decision during release preparation, and the current specification and changelog are authoritative.